Aisha, a tenant administrator at a public works agency, wants everyone at `example.gov` to join the main organization in Claude for Government and the members of the "Engineers" directory group to join another. She looks for a text box to type a domain pattern and finds none.

An email domain sign-in rule matches the domain of the user's email address exactly. Aisha chooses the domain from the tenant's verified domains and cannot type an arbitrary one. She picks `example.gov`, selects the main organization as the target, and clicks **Add rule**.

The engineers need a different tool. To place people in an organization by group, Claude for Government uses a provisioning rule, which matches on directory groups synced through SCIM, the protocol that identity providers use to push users and groups. That section of the console appears once SCIM is connected.